**Is there a monthly cap on Claude in a freshly connected workspace?**

There may not be one that is specific to Claude Tag. A Claude Enterprise organization that has just connected a Slack workspace and plans to enable Claude there with Terraform and the beta Claude Tag API should look in claude.ai first. Until a person saves a value there, Claude Tag carries no monthly limit of its own. The setting to check before turning Claude on is the Claude Tag spend limit.